A biostatistician receives a draft protocol from a colleague who admits that he skipped every optional statistics question. To review the enrollment figure, she needs to know what error rate, power and participant loss were assumed.

The draft was produced with the clinical-trial-protocol skill from Anthropic's life-sciences repository. When the user does not supply custom values, the skill runs `scripts/sample_size_calculator.py` with three defaults:

```bash
  --alpha 0.05 \
  --power 0.80 \
  --dropout 0.15 \
```

Alpha is the Type I error rate, here 5%. Power is 80%, and the expected dropout rate is 15%. The same defaults apply to continuous endpoints, such as a mean change, and to binary endpoints, such as a success rate. Had her colleague agreed to customize the optional parameters, each value he provided would have replaced the matching default in the command.